**Do I need to write my own change summary for users, or will Claude say what it edited once the text editor tool call goes through?**

Anthropic's example on the Messages API shows what can come back. There, `claude-opus-5-6` fixes `primes.py` with a `str_replace` call to the text editor tool (`str_replace_based_edit_tool`, type `text_editor_20250728`), and the application reports success in a `tool_result`.

Claude's final message, a text block with `"stop_reason": "end_turn"`, locates the bug in the `get_primes` function at line 19. It shows the line before, `for num in range(2, limit + 1)`, and after, `for num in range(2, limit + 1):`. It also explains that Python requires a colon after statements that start a code block and raises a syntax error without one.